**Relevant sources delivered in conversation**

Receiving relevant sources inside a conversation, already processed, is an alternative to hunting through search results by hand. Anthropic put it this way in March 2025: "Instead of finding search results yourself, Claude processes and delivers relevant sources in a conversational format." That sentence describes web search in Claude, a feature first offered on March 20, 2025 through conversations with Claude 3.7 Sonnet.